**Q: Setting up two-step verification on claude.ai. Clicked "Text me a code," nothing came. Now what?**

Look at the phone number displayed above the code box first and check it for mistakes. If it's wrong, click "Use a different number" and enter the number again. Keep in mind what Claude's two-step verification by text message accepts: a mobile number from a supported location that can receive text messages. A landline or a number created with a calling app can't be used. When the six-digit code does arrive, enter it and click "Confirm" to finish turning the feature on.